**Deleting `active` or `draining` External Storage**

When a Claude API delete request leaves External Storage in place because it is `active` or `draining`, the response is an HTTP 400 with a message describing the next step. (Active storage that was never attached is deleted at once unless an Enterprise Frontier Safeguards workspace policy lists it.) The `draining` case needs a follow-up: an irreversible removal may have begun, which `status.removal_started` on the retrieved storage reveals. The beta Delete External Storage endpoint labels this failure `external_storage_in_use`.